**Q: We already use Sumsub. Am I right that the Claude integration has its own tools for AML cases and fraud networks, beyond basic applicant records, and something for transactions too?**

That is correct. The Sumsub integration in the Claude marketplace includes six applicant lookup tools. Four are general: `applicant_list`, `applicant_get`, `applicant_status_get` and `applicant_timeline_get`. The other two match the areas you asked about: `applicant_aml_case_get` for AML (anti-money-laundering) cases and `applicant_fraud_network_list` for fraud networks. Transactions have a pair of their own, `transaction_get` and `transaction_list`. Sumsub's listing says the integration pulls live data on identities, businesses, transactions, AML screening cases and fraud networks once Claude is connected to your Sumsub account.